Before adding per-customer attribution to a Claude API integration, look at whom the requests serve. If nobody but your own company uses Claude, you can skip it. The attribution exists for a different situation, in which customers reach Claude through your product or platform, as app users do through a support chatbot. Anthropic's feature for that situation is user profiles, and whether you need them depends on who the requests are for.